The reminder system example in the Claude Academy course "Building with the Claude API" gives Claude three tools, implemented as Python functions. `get_current_datetime` is there because Claude needs to know the current date and time. `add_duration_to_datetime` performs date arithmetic by adding a duration to a date and time. `set_reminder` supplies the way to set a reminder. Each function has a corresponding schema, and the application passes the three schemas to Claude in the tools list of its request.